**Q: If I bundle my Asana calls into one batch request, that counts once against the rate limit, doesn't it?**

It doesn't. The asana-api skill's reference in Anthropic's claude-tag-plugins repository states that each action in `POST /batch` counts as a separate request against both the standard per-minute rate limiter and the concurrent request limiter. A 10-action batch consumes 10 requests, and the whole batch returns `429` if any action would exceed limits.

Asana's Batch API accepts up to 10 sub-requests in one call. They go in `data.actions[]`, each shaped as `{relative_path, method, data?, options?}`, with `relative_path` rooted at `/api/1.0`. The response is an array of `{status_code, body, headers}` in request order, so each result lines up with the action you sent in that position.